Rafael's inputs for explaining a funnel dip are scattered: a CSV in Downloads, release notes on the desktop, last week's write-up somewhere else. He wants Claude to see all of it together.

Claude Cowork handles this with a working folder. Rafael drags the files into one folder on his machine: the Amplitude or Mixpanel CSV export, the changelog if it is a flat file, and, optionally, last week's narrative for comparison. Then he points Claude at that folder. A folder such as `Product / metrics / wk17` might hold:

```
amplitude-activation-funnel-wk17.csv
looker-retention-by-plan.csv
changelog-apr.md
narrative-wk16.md   (optional)
```

Claude reads from the folder and writes its output back to the same place, so the new narrative and the chart images appear next to the files they were built from.